`environments/<name>.yaml` makes `ant apply`, the `ant` CLI's sync command for Claude Managed Agents, create an environment. For that reason the file is left unwritten when an existing environment is being reused, because it would produce a second one. The command then names only the remaining files:

```sh
ant apply agents/<name>.md
```

Wherever an environment has to be named, the existing `env_...` ID is supplied: in the runtime code, and in the `environment_id` field of a deployment file.